Newly promoted to run a warehouse operations team, Dele has never set up regular meetings with direct reports. He wants a standing slot with each person, a list of talking points both sides can see, and a quick way to know who he meets next.

If his company uses Windmill, the Windmill HR connector for Claude covers this through its 1:1 features, where a 1:1 is a one-on-one meeting. The marketplace listing names three abilities: creating recurring 1:1s, preparing and updating shared agendas, and checking upcoming meetings. Dele can ask Claude to create a recurring 1:1 with a team member, add topics to the shared agenda before they meet, and tell him which meetings are coming up.